**Q: I copied a Zoom MCP search example that uses `query`, `startDate`, `endDate` and `pageSize`. Those are still the parameter names, right?**

They aren't. The tool reference in the Zoom plugin for Claude (`partner-built/zoom-plugin` in anthropics/knowledge-work-plugins) warns against relying on older examples that use `query`, `startDate`, `endDate` or `pageSize`. The current live schema uses `q`, `from`, `to` and `page_size`. A `search_meetings` call with a keyword and a page size therefore takes arguments like these:

```json
{
  "q": "budget",
  "page_size": 50
}
```

If you want to verify the names yourself, the live response to the MCP protocol call `tools/list` is the authoritative source for current schemas.